A front-end contractor named Tomás types `/deploy` out of habit while he works on files in `apps/web/`. That folder has its own release instructions under the same name, and he worries that the short command makes Claude Code ignore them.

Both sets of instructions are skills, meaning folders with a `SKILL.md` file. One `deploy` skill sits at the repository root, and the other is nested in `apps/web/.claude/skills/`. The command `/deploy` runs the root skill, but Claude Code also lists the directory-qualified variants, such as `/apps/web:deploy`, for Claude. The list comes with an instruction to invoke the variant whose directory holds the files Claude is working on, so the nested skill still applies to Tomás's work in `apps/web/`.

This depends on the nested skill having loaded. In a session started above `apps/web/`, it loads once Claude reads or edits a file there, except while the sandbox is on.